`maxRetries` is the Anthropic TypeScript SDK option that configures or disables automatic retries, and its default is 2. Passed to the `Anthropic` constructor, it sets the default for all requests from that client. Passed in the second argument of a method such as `client.messages.create()`, it applies to that one request. A value of 0 turns retries off:

```typescript
const client = new Anthropic({
  maxRetries: 0 // default is 2
});
```